**Fields of a `user.tool_confirmation` event in Ruby**

`user.tool_confirmation` settles a Claude Managed Agents (beta) tool call that is paused for approval. Besides `type`, it has `tool_use_id`, set to the `id` of the tool-use event, and `result`, which is `"allow"` or `"deny"`. The decision logic is yours to write: ask a person, or apply a rule of your own. Unattended runs should get `"deny"`, and code must never allow every paused call.

```ruby
client.beta.sessions.events.send_(
  session.id,
  events: [{
    type: "user.tool_confirmation",
    tool_use_id: event.id,
    result: approve(event) ? "allow" : "deny" # approve is your own method
  }]
)
```